Tomoko built a custom status line for Claude Code, a script that reads JSON on stdin and prints a short summary. She changes effort levels through the day and often forgets the current one, so she keeps a sticky note on her monitor.

Her script can show that information itself. Claude Code 2.1.119 (April 23, 2026) added two fields to the status line's stdin JSON: `effort.level` and `thinking.enabled`. The first carries the effort level and the second indicates whether thinking is on.

Tomoko needs to parse the JSON that her script already receives, read `effort.level` and `thinking.enabled`, and include both in the printed text. The fields arrived in 2.1.119, so she should run `claude --version` first if they seem to be missing from the input.